**Comparison: viewing and managing Zoom Contact Center configuration**

Zoom's classic OAuth scopes, the named permissions that an app is granted, often come in pairs for Zoom Contact Center: a `:read:admin` scope for viewing a resource and a `:write:admin` scope for managing it. The table sets four pairs side by side, using the API lists in `classic-scopes.md` from the Zoom plugin for Claude.

| Scope prefix | `:read:admin` APIs | `:write:admin` APIs |
|---|---|---|
| `contact_center_region` | Get a region, List regions, List a region's users | Create a region, Update a region, Delete a region, Assign users to a region |
| `contact_center_role` | Get a role, List roles, List users of a role | Create a role, Update a role, Delete a role, Duplicate a role, Assign a role, Unassign a role, Delete role privileges |
| `contact_center_variable` | Get a variable, List variables, Get a variable group, List variable groups | Create, update and delete for both variables and variable groups |
| `contact_center_variable_log` | List variable logs, Get a variable log | Delete a variable log |

The write scopes differ widely in breadth. The role scope has seven APIs, including both assignment and unassignment, while the region scope lists Assign users to a region and no API for unassigning them. Variable logs are kept apart from variables, and their write scope holds one deletion API.

Routing profiles are grouped differently. One scope, `contact_center_routing_profile:read:admin` ("View routing profile information."), spans both kinds of profile. It covers Get an agent routing profile and List agent routing profiles, and equally Get a consumer routing profile and List consumer routing profiles.